**`/v1/environments`: ZDR and HIPAA status?**

*Just that endpoint. Does it get different treatment from the rest of Claude Managed Agents?*

It gets the same treatment. Claude Managed Agents, which is in beta, has one data handling status, and three endpoints fall under it:

- `/v1/agents`
- `/v1/sessions`
- `/v1/environments`

For HIPAA, the status is "Not eligible", and it applies to all Managed Agents sub-features. For zero data retention (ZDR), the status is also "Not eligible", with one exception: self-hosted Managed Agents under Legacy ZDR. Unless that exception describes your setup, calls to `/v1/environments` are eligible for neither, exactly like calls to `/v1/agents` and `/v1/sessions`.